Before adopting a warning rule, a DevOps engineer lists some paths from his project and wants to know which of them would set it off: `app/.env`, `app/.env.production`, `config/credentials.json`, `deploy/secrets/db.yaml` and `src/main.py`.

The rule is `warn-sensitive-files`, an example in the hookify plugin of anthropics/claude-plugins-official. It tests the file path against this regular expression:

```
\.env$|\.env\.|credentials|secrets
```

The `|` characters separate four alternatives, and any one of them is enough. `\.env$` matches a path that ends in `.env`, which covers `app/.env`. `\.env\.` matches a path that contains `.env.`, which covers `app/.env.production`. The plain words match a path containing "credentials" or "secrets" anywhere, so `config/credentials.json` matches by its file name and `deploy/secrets/db.yaml` matches by its folder name. The path `src/main.py` fits none of the four alternatives, so editing it brings no warning from this rule.